Attendee or host is a choice that an iOS app using the Zoom Meeting SDK makes in its own business logic. The choice is expressed as a number for the signature role, with `1` meaning host and `0` meaning attendee. According to the partner-built Zoom plugin in Anthropic's anthropics/knowledge-work-plugins repository, this number goes in the environment variable `ZOOM_ROLE`, which its iOS reference lists as required.